**SEP-2640 baseline: loading a skill by URI**

SEP-2640, the Skills Extension proposal for the Model Context Protocol (MCP) created on 2026-04-23, places a baseline requirement on hosts, the applications that connect a model to MCP servers: they MUST support loading a skill given only its URI. A skill here is an Agent Skill, a directory with at least a `SKILL.md` file of workflow instructions. Where the URI came from does not matter. It may appear in the server's instructions, in another skill, or in something the user supplied, and in each case the model can read the skill. The proposal is Final and kept as a historical record.